Grant writers at small nonprofits want an assistant that finds current funding programs and reads their eligibility pages. The developer has sketched a scraper, a queue for search queries and a loop that feeds page text back to Claude, and estimates weeks of work.

The Claude API offers web search and web fetch for this job. Web search lets Claude search the web, and web fetch lets it retrieve page content. Both are server-side tools: they run on Anthropic's infrastructure, so the app executes nothing itself. The developer includes the tool definitions in the request:

```json
{
  "tools": [
    { "type": "web_search_20260318", "name": "web_search" },
    { "type": "web_fetch_20260318", "name": "web_fetch" }
  ]
}
```

Claude then handles the queries, the fetching and the result processing automatically, which replaces the planned scraper, queue and feedback loop.